**Pointing a Claude apps gateway at an identity provider on localhost**

An identity provider running at a loopback address, for example `http://localhost:8081`, is refused as an issuer by the Claude apps gateway. The plain `http://` scheme is not the cause, since the gateway does accept `http://` values for `oidc.issuer`, although HTTPS is the right choice for production. The refusal comes from the SSRF guard, which protects against server-side request forgery. To permit the loopback issuer, put the environment variable `CLAUDE_GATEWAY_ALLOW_LOOPBACK=1` in the environment of the gateway itself.